**Q: Our code branches on `stop_reason` from Text Completions. We're moving to the Claude Messages API as part of the `anthropic` Python SDK 1.x upgrade. Which values should we recheck?**

The two you already handle survive the move: `"stop_sequence"` and `"max_tokens"` carry over to the Messages API. What's new is `"end_turn"`, the value that marks a normal completion. Branching written in the completions era won't know about it, so add a case.

```python
if message.stop_reason == "end_turn":
    ...  # normal completion
elif message.stop_reason == "stop_sequence":
    ...
elif message.stop_reason == "max_tokens":
    ...
```

In this snippet, `message` is the result of `client.messages.create()`, and `stop_reason` reports why generation ended.